**Telling an MCP client a resource's format and how to treat it**

A Model Context Protocol (MCP) server on the 2026-07-28 schema can tell a client what format a resource has, provided the server knows it. A Markdown file, for example, is marked `text/markdown`, and that string belongs in the `mimeType` field of the `Resource`. The server can separately pass the client an object of type `Annotations`, which can inform how the resource is used or displayed. That object goes in the `annotations` field. A valid `Resource` can omit either field or both.